# Troubleshooting: shell commands in Manual mode in the Claude tab (Claude Desktop on 3P)

**Applies to:** Claude Desktop on 3P 19.39161.1 or later with Google Cloud's Agent Platform, for sessions in the Claude tab in **Manual** mode.

**Background.** These sessions ask the inference provider to review Claude's shell commands and the sub-agents that Claude starts. Runs of a scheduled task are covered, and so is a chat with advanced file analysis on.

**A command never ran, and the user saw no prompt.**
One cause is that the review flagged it. A flagged command doesn't run, and Claude doesn't ask the user about it.

**A command ran although the provider returned no verdict.**
This is the default. Without a verdict, your `builtinToolPolicy` setting decides, and by default the command runs. To have Claude ask the user first, set `Bash` to `"ask"` in that policy.

**Claude refused a command that got no verdict.**
Claude can refuse when the request's content prevented the review, for example because the request was too long.

**Turns in the Claude tab fail behind our proxy.**
A proxy that refuses requests asking for the review can make turns fail. Configure it to pass each request through unchanged.

**Reviews continue although `autoModeEnabled` is `false`.**
That key doesn't govern this review, and no Claude Desktop setting turns it off. Every request of such a session describes the session to the provider, including details such as folder paths and a user name.